# Glossary: background work in Claude Managed Agents (beta)

**Multiagent session.** A Managed Agents session in which one agent, the coordinator, hands work to other agents. The agents share one container and filesystem, and each runs in its own thread with a separate conversation history.

**`multiagent_20261001`.** The type of the top-level `multiagent` field that supports dynamic workflows. On platforms other than Amazon Bedrock it needs the `managed-agents-2026-04-01` beta header, which the SDK adds to `client.beta.agents.*` and `client.beta.sessions.*` calls on its own. Amazon Bedrock does not take this type.

**Roster.** The agents listed in `subagents.predefined_agents`, which the coordinator tasks directly. A session holds 25 child threads at once, so a job with more pieces than that has to pass through a roster in batches.

**Workflow.** A program, authored by the agent, that runs many agents in phases and merges what they return.

**Workflow run.** One execution of a workflow. The server carries it out in the background. The agent that launched it is therefore free: it may take up other work or finish its turn, and the run keeps going either way. When a job has more pieces than the roster can run at once, the agents of a run work through all of them phase by phase, without batching. Every agent in a run uses tokens, so the session needs a budget.

**Dynamic workflows (Managed Agents).** The setting that lets an agent write workflows and start runs:

```python
multiagent={"type": "multiagent_20261001", "workflows": {"type": "enabled"}}
```

**Dynamic workflows (Claude Code).** A separate feature with the same name, reached through Claude Code's `Workflow` tool. The `multiagent` setting above belongs to a Managed Agents agent and does not refer to that tool.